**Before we launch SSO for self-hosted Claude Managed Agents, which settings could let in more people than I intend?**

Check two fields in every entry of `auth.issuers`, the list of OpenID Connect issuers the server trusts.

The first is `audiences`, the values that a token's `aud` claim can carry. Listing an application's client ID there lets the server accept tokens that the application already holds. It accepts them from anyone who has one, so do this only when those tokens go nowhere else.

The second is `default_role`, the role given to a caller whose groups match none of the `roles` entries. It has no default. Set it only if everyone who can obtain a token for that audience should have access. Otherwise, leave it out and define `roles`, since each entry needs at least one of the two.